"Default effort" in a Claude model's specifications is the default value of the effort parameter on the Claude API. Effort is the parameter that steers adaptive thinking, in which the model decides how much to think. Claude Opus 5.6, Claude Sonnet 5.6 and Claude Haiku 5.5 default to `medium`, and Claude Fable 5.2 defaults to `high`. A model that has no default effort value does not support the effort parameter.